While designing a database table for a chess-coaching site, a developer declares three columns for everything the coaching agent emits: identifier, kind and time. She plans to insert whatever arrives on the live connection.

The columns suit persisted events in Claude Managed Agents, which always include `id`, `type` and `processed_at` (ISO 8601). The plan does not suit the live-preview events `event_start` and `event_delta`. Those exist only on the stream, `GET /v1/sessions/{id}/events/stream`, and carry only the `id` of the event being previewed. They have no `processed_at`, and the `id` points at another event.

Her handler should treat previews as display material, matched by `id` to the event they preview, and store only persisted events. The time column also needs to accept `null`, because an event she sends has `processed_at` set to `null` while it is queued behind earlier ones.